**Reading a failed batch request**

When processing fails for a request in a Claude API Message Batch, the details sit two levels deep. Under `result`, the outer `error` has `type: "error"` and a `request_id`, which may be a string or null. Inside it, a second `error` holds the `type` and `message`, so the category is at `result.error.error.type`. The inner object is an `ErrorObject`, the outer one is an `ErrorResponse`, and the result carrying them has `type: "errored"`.